After a first pass at his variance slides in Claude Cowork, Samuel, a divisional finance director at an energy company, sees two things to fix. The board responded well to a waterfall chart last time, and he wants one again. The drivers page also carries more backup detail than directors will read.

Two additions to the Claude Cowork prompt produce a better draft. The first specifies the chart type:

```
Use a waterfall on the drivers page
```

The second asks for speaker notes:

```
put the supporting detail in the notes pane, not on the slide
```

Naming the chart gets Samuel the type that survived the last board review. Moving the detail into the notes keeps the page clean and leaves the backup one click away.